One imagined future for threat modeling gives every service its own AI agent that knows the service very well. The agents would exchange information much as the services might in production: this is my threat model, this is where my data comes from. Uber CISO (Chief Information Security Officer) Philip Martin described this as something he can imagine in the not-too-distant future, speaking to Anthropic for an October 13, 2026 interview. He predicted it would raise security work to the next level of efficacy and called it the team-of-agents effect.